**Tracing an unexpected `X-Environment` header**

Suppose a program built on the SDK, or Claude Code, starts sending `X-Environment: staging` although you configured that header only for the `ant` CLI. The likely cause is an exported variable that those programs also read when they run in the same terminal. To see what an `ant` command itself sends to the Claude API, print its request:

```bash
ant --debug beta:agents list
```

The variable to look for is `ANTHROPIC_CUSTOM_HEADERS`, which the latest `ant` version supports everywhere but on Claude Models on Google Cloud (Anthropic managed).